Building a shared Terraform module for a university's Slack setup, a platform engineer has already written logic that reports where the chosen model setting comes from. He wonders whether he must start over to report the same thing for the reply setting.

He does not. In the `anthropic_beta_claude_tag_slack_workspace` data source of the Anthropic Terraform provider (public beta), `sources` names the settings level behind each value in `settings`, and `sources.model` and `sources.reply_mode` have the same nested structure. Both contain `default`, `slack_channel`, `slack_default`, `slack_grid_channel`, `slack_parent_channel` and `slack_workspace`, so a path that works under one has a counterpart under the other.

Two members need care. `default` and `slack_default` have no nested attributes documented under either `sources.model` or `sources.reply_mode`, so his module has no documented identifier to read from them. The other four members do carry identifiers.